**I'm writing prompts for a Seedance video made of several clips. Does the QuickDesign skill have any advice on what each clip's prompt should say about the camera?**

It does. The QuickDesign skill in the anthropics/claude-plugins-community repository has a reference file, first-frame-not-camera-motion.md, on multi-segment videos made with Seedance R2V (reference-to-video; QuickDesign's CLI lists Seedance 2.0). Its rule is that every segment's prompt describes the framing the segment opens on, such as wide, medium, close or over-shoulder. The prompt should not describe a camera-motion arc like a slow zoom-in, a pull-back or a static hold. QuickDesign's stated reason is that camera-motion language behaves unreliably from one segment to the next and clutters the prompt.